You are not charged for a thinking block that the Claude API strips out of a Messages API request, whether the cause was changed history, a model switch or another account's block. To see which block was stripped, send the beta header `thinking-binding-controls-2026-08-01` and read `input_transformations`. A path like `messages.7.content.0` counts positions in the `messages` array you submitted, so it maps directly onto your own request. The entry that records a removal looks like `{"type": "thinking_dropped", "path": "messages.7.content.0", "reason": "prefix_binding_mismatch"}`, and its type is `thinking_dropped`.